A contractor has inherited a virtual property-tour app from another developer and set it up on her own machine. Each attempt to enter a video session ends with "Auth failed", and she is unsure whether to search the code or the configuration.

For an app built on the Zoom Video SDK, the Zoom plugin for Claude has an entry on this. The plugin is partner-built and lives in the anthropics/knowledge-work-plugins repository. Its Video SDK troubleshooting reference says that "Auth failed" on joining a session is possibly caused by invalid SDK credentials, and the solution is to check the SDK Key and Secret. She should look at both values that her setup uses and confirm they are the right ones. The reference treats this separately from "Invalid signature", which it links to a malformed or expired JWT.